An always-thinking model is a Claude model on which thinking cannot be turned off. Asked to do so, the Claude API replies with a 400 `invalid_request_error`:

```text
"thinking.type.disabled" is not supported for this model. Use "thinking.type.adaptive" and to minimize thinking, set "output_config.effort" to "low".
```

Sending `"between_tools"` gets the same wording with that name in place of `disabled`. Two options remain: omit `thinking` and lower the effort, or change to a model that can turn thinking off.